**Refusals arriving without a credit token in a Claude SDK**

One cause of token-less refusals is a configuration that stops `fallback-credit-2026-07-01` from being sent. In Ruby, Java, C#, TypeScript and Python, the beta client-side refusal fallback middleware (which retries refused requests on other models) attaches that beta by default, but an empty list removes it. The Go and PHP SDKs can't be configured this way, since they always include it. In the other five languages, the setting to inspect is the middleware's `betas` option.